**Switching an agent from planning to implementation**

An agent on Claude Fable 5.1 finishes its planning phase, and the application wants to give it different instructions for writing code. Replacing the `system` parameter looks natural, but it has a double cost in the Claude API. Existing thinking blocks fail the prefix check, which demands unchanged content ahead of each block, and the prompt cache is invalidated from where the change begins. The application should keep `system` and `tools` as they were and deliver the new instructions, or a tool change, in a mid-conversation system message.